A scheduling product for dental clinics calls Anthropic's customer registration endpoint every time a clinic signs in, on the assumption that a repeat call finds the existing entry.

The assumption is unsafe: `POST /v1/user_profiles` isn't idempotent. The call registers an end customer as a user profile, used to attribute Claude API requests to that customer, and returns an ID that starts with `uprof_`. Each clinic should be registered once, with the ID saved on the product's own customer record and reused from there.

```python
profile = client.user_profiles.create(
    name="Example Corp",
    external_user_details={"reference_id": "cust-123"},
)
# store profile.id on the clinic's record
```

With this Python SDK call moved to a one-time step, sign-in only reads the stored ID. The TypeScript equivalent is `client.userProfiles.create`.